**When one tool needs what another tool made**

Priya is building a server that lets a catering company's clients assemble a menu by chatting with Claude. One tool starts the menu, and another adds dishes to it. She remembers that the protocol used to group related calls for her, and she plans to rely on that grouping.

That plan doesn't work with the current version of MCP (Model Context Protocol). Older versions put a series of tool calls into one group, called an MCP session, but the current version has no MCP sessions. Priya's MCP server needs its own way to tell which calls belong together.

The replacement is a handle, an ID for a record. Her menu-starting tool saves the new menu and returns an ID to Claude. Her dish-adding tool takes that ID as an input and uses it to find the right menu.